Emergent's app builder uses Anthropic models behind the scenes, and Mukund of Emergent said this gives the team a quick way to diagnose problems. When the team sees a behavior in its product, it can debug locally via Claude Code to tell whether the cause is model behavior or a harness issue. "This has tremendously helped improve our triage cycles," he said in "The Claude Code guide for startups," published August 20, 2026.